**Q: On a HIPAA-ready Enterprise plan, can members run Covered Models in Claude Code and Cowork and stay under the BAA?**

Yes, once the HIPAA configuration is applied to Claude Code (local mode) and Claude Cowork (local mode), where local mode means a session running on a member's own computer. With that organization setting in place on a HIPAA-ready Claude Enterprise plan, members can use Covered Models, the Anthropic models that require 30-day data retention, in both products under the Business Associate Agreement (BAA). Watch for one conflict: if your organization has zero data retention (ZDR) for Claude Code, Claude Code can't use Covered Models unless Anthropic has expressly authorized it for your organization.